**What is the knowledge-wiki quickstart in Anthropic's claude-quickstarts repo, and who is it for?**

It is a tutorial titled "Knowledge wiki with a dynamic workflow", kept in `managed-agents/knowledge-wiki` of the anthropics/claude-quickstarts GitHub repository. It reads a document corpus once and distills it into a knowledge wiki, which is plain markdown held in a Claude Managed Agents memory store. Questions are then answered from that wiki. The intended audience is developers whose agents answer repeated questions over a set of documents that changes slowly. The suggested way to use it is to run it top to bottom once on the worked example and then point it at your own corpus.